The setup component of a Claude Enterprise MCP tunnel keeps a stored certificate authority (CA) when it runs again. To replace a CA that setup created, work in the cluster or on the first host and begin with these steps:

1. Record the old CA fingerprint.
2. Ask an Owner for a setup token, created under **Setup tokens**.
3. Delete the stored CA.
4. Run setup.

Hold off on the deletion until the tunnel has room for a new CA. These steps apply only if you supplied no certificate.